With the defaults of 28 for `transcripts_expiry_days` and 2555 for `review_expiry_days`, a review summary in a customer-held Enterprise Frontier Safeguards (EFS) bucket on Amazon S3 expires after 28 days, because the shorter limit wins. The path `review-summaries/` falls under the broad `review-` prefix, where `review_expiry_days` covers current and noncurrent versions alike, and also under its own rule, which uses `transcripts_expiry_days` with 3 noncurrent days just as `transcripts/` does. The Terraform ids are `anthropic-efs-review-expiry` for the broad rule, `anthropic-efs-review-summaries-expiry` for summaries and `anthropic-efs-transcripts-expiry` for transcripts.